# Field reference: identifying agents and threads in multiagent events

Claude Managed Agents (beta, header `managed-agents-2026-04-01`) gives each agent of a multiagent session its own session thread. The session-level event stream is called the primary thread, and every other thread is a child. Several fields say who is involved in an event, and this reference explains each one.

**`session_thread_id` and `agent_name`.** Both arrive on `session.thread_created`, the primary-stream event that announces a new thread. If a workflow run created the thread, the event includes that run's `workflow_run_id` as well.

**`to_session_thread_id`, `to_agent_name`, `content`.** These belong to `agent.thread_message_sent`. On the primary stream, the event is a task or follow-up going from the primary thread's agent to a subagent.

**`from_session_thread_id`, `from_agent_name`, `content`.** These belong to `agent.thread_message_received`. On the primary stream, the event is a subagent's report or question addressed to the primary thread's agent.

"Sent" and "received" are always stated from the position of the thread whose stream you are reading. One delegated task therefore has two names: it is sent on the primary stream and received on the child's stream.

Two cases need special handling in code that reads these name fields:

- **Advisor consultations** reuse the ordinary thread event types under a reserved name, `anthropic.advisor`. It fills `agent_name` on lifecycle events and `from_agent_name` when the advice is delivered.
- **Workflow prompts** have no sender name. A workflow is a program written by the primary thread's agent and executed by the server. The first `agent.thread_message_received` on each run thread is the prompt that this program produced. `from_session_thread_id` holds the primary thread's ID, while the API leaves `from_agent_name` unset. The API makes no guarantee about the prompt's text, so do not parse it.